Two friends are making an online trivia game on Convex. Their to-do list is long: decide how to structure the data for players and rounds, add sign-in, store uploaded avatar pictures, start a new quiz every evening, and let several people play together live. They wonder whether one add-on for Claude covers all of that design work.

Convex Backend, a plugin made by Convex and listed on the Claude marketplace, names these areas. According to its listing, it helps Claude design schemas, server functions, auth, file storage, scheduled jobs, and real-time multiplayer features on Convex. The data structure falls under schemas, sign-in under auth, and avatars under file storage. The evening quiz is a scheduled job, and live play is a real-time multiplayer feature. Server functions, the sixth item on the listing, covers the game logic that runs on the backend.